Bots and teammates sometimes open pull requests on a project's branches, so a status page needs more than an author filter to list open PRs. A branch-prefix search, `gh pr list --repo <repo> --state open --search "head:<prefix>"`, picks those up. Its results are merged with those of `gh pr list --repo <repo> --state open --author <author>`, and duplicates are removed by number. Each query adds `--json number,title,url,headRefName,isDraft,mergeable,reviewDecision,reviewRequests --limit 100`. This two-query union is how the project-artifact skill in anthropics/claude-plugins-official collects open PRs.